Context for delegated work can sit in the tools a person already uses, in their browser, or in their documents. Anthropic says that Claude's mode for multi-step work has tools for gathering context from all three of those places. That mode is Cowork, and a walkthrough of the tools forms part of Anthropic's hands-on introductory webinar, "Cowork Workshop: Foundations".